**I'm new to administering Claude at my company, and people keep saying "parent organization" and pointing me at admin.claude.com. What is a parent organization, and what lives at that address?**

A parent organization represents your company as a whole across its Claude Enterprise organizations and its Claude Platform organizations. The address admin.claude.com is where centralized management runs. That feature, which Anthropic released in beta on November 5, 2026, gives the parent organization an admin console of its own. From that console a company handles single sign-on, directory sync (SCIM), domain verification and groups for the organizations beneath the parent.